Text written between tool calls and text written at the end of a task have different readers. Clipped shorthand is acceptable in the first case, whereas the final summary goes to someone who witnessed none of the work. In extended or agentic conversations, Claude Fable 5 can produce hard-to-follow output: chains of arrows, heavy implementation detail, overly technical wording, or allusions to thinking that was never visible to the user. Prompt text that draws the line between the two audiences mitigates this, and it is called a communication-style addendum.